In anthropics/claude-code-playground, Anthropic's GitHub repository of Claude Code setups, skills and demos, the `CLAUDE.md` file limits what may be named. Only publicly available models may be referenced, and only by their public names. The file also lists seven kinds of material that must never be added: internal codenames, go-links, internal hostnames, Slack links, internal document links, customer data and internal metrics.